After an API call to Claude in Amazon Bedrock fails, record the `request-id` from the failed response, since it belongs in the support request. Your AWS account ID goes in the same request. With both identifiers in hand, send the report to the teams that support Claude in Amazon Bedrock: your AWS account team or AWS Support.